**How indirect prompt injection reaches a scripted agent**

Indirect prompt injection, with async tools in Claude Managed Agents (beta), travels through tool results. The agent calls tools from scripts, a result carries text from outside your control, and a script can pass that text on to the agent. A ticket, an email, or a fetched page can all be the carrier. An attacker who can influence the text might use it to try to redirect the agent. There is a second hazard while a call is open: the agent might mistake the outside text for that call's result.